Jonas has a calendar reminder that says "check for new survey export, rerun analysis." It fires, he is busy, and the summary goes out a week late.

A scheduled task in Claude Cowork handles the repetition each survey cycle. Jonas can ask Claude to set one up, or open Scheduled in the sidebar. An example request:

```
Set up a scheduled task for every Monday at 9am: if a new export is in People/engagement-<quarter>, run /org-planning against it and write the People brief and action plan to that folder.
```

Here `/org-planning` is the Human Resources plugin skill that Jonas has customized with his own practices. The task runs every Monday at 9:00am, and the condition in the request limits the analysis to when a new export is present. The one-page brief and 30-day action plans are written to that quarter's folder.